# Comparison: Zoom Webinar Branding, Survey, Template and Panelist Scopes by Action

A Zoom granular OAuth scope is a permission string whose middle segment names an action. This table regroups several webinar endpoints by that action, using the scopes given in the granular scopes reference of the Zoom plugin in Anthropic's knowledge-work-plugins repository.

| Action | Endpoint | Base scope |
|---|---|---|
| `read` | Get webinar's session branding | `webinar:read:branding` |
| `read` | Get a webinar survey | `webinar:read:survey` |
| `read` | List webinar templates | `webinar:read:list_templates` |
| `write` | Upload a webinar's branding wallpaper | `webinar:write:branding_wallpaper` |
| `write` | Upload a webinar's branding virtual background | `webinar:write:branding_virtual_background` |
| `write` | Create a webinar template | `webinar:write:template` |
| `update` | Set webinar's default branding virtual background | `webinar:update:branding_virtual_background` |
| `delete` | Delete a webinar's branding wallpaper | `webinar:delete:branding_wallpaper` |
| `delete` | Delete a webinar survey | `webinar:delete:survey` |
| `delete` | Remove all panelists | `webinar:delete:panelist` |

The reference lists every scope in the table with two further variants, one ending in `:admin` and one ending in `:master`. For "Remove all panelists" those are `webinar:delete:panelist:admin` and `webinar:delete:panelist:master`.

Grouping by action brings out some contrasts. Virtual backgrounds are uploaded under a `write` scope, while choosing the default one is an `update` on the same resource name. Wallpaper uses `branding_wallpaper` for both upload and deletion, so the action alone separates the two scopes. The template resource is `template` for creation and `list_templates` for listing. The panelist scope is singular even though the endpoint removes all panelists.